Creating an agent with AWS credentials means letting curl sign the request with SigV4. The `--aws-sigv4` option carries the region and the string `aws-external-anthropic`, `--user` supplies the key pair, and two headers pass the session token and the workspace ID. The POST goes to `https://aws-external-anthropic.$AWS_REGION.api.aws/v1/agents` and needs `anthropic-beta: managed-agents-2026-04-01`. This is the Create Agent call of the Managed Agents beta on Claude Platform on AWS.

```bash
--aws-sigv4 "aws:amz:$AWS_REGION:aws-external-anthropic" \
--user "$AWS_ACCESS_KEY_ID:$AWS_SECRET_ACCESS_KEY" \
-H "x-amz-security-token: $AWS_SESSION_TOKEN" \
-H "anthropic-workspace-id: $ANTHROPIC_AWS_WORKSPACE_ID" \
```